**I'm new to analytics work and not sure how to phrase requests. What should I actually type to get Product Tracking Skills going?**

The Claude plugin marketplace listing for Product Tracking Skills suggests five plain-language prompts to try. To begin, you can say "model this product for tracking" or "audit our current analytics". For planning, the suggestion is "design a tracking plan for our app". Once a plan exists, "generate Segment implementation code from our tracking plan" asks for code, with Segment as the example analytics platform. Later, when the product changes, you can ask "what tracking does this new feature need?" The plugin also offers seven slash-command skills, such as /product-tracking-model-product and /product-tracking-audit-current-tracking.